An endpoint engineer, Callum, looks after four hundred laptops running a mix of macOS, Windows and Linux. He has been asked to give every Claude Code user the same fixed tool connections, and he does not want to email a file around and hope people copy it correctly.

He doesn't need a special installer for `managed-mcp.json`, the file that sets Claude Code's fixed list of MCP servers. Any process that can write to a system path with administrator privileges can deploy it. Across a fleet that usually means device management tooling: Jamf or a configuration profile on macOS, Group Policy or Intune on Windows, and the fleet management tool of his choice on Linux. Server-managed settings are not an option for delivery, because `managed-mcp.json` is a standalone file.